Long-lived connections fare badly on the network where Kofi hosts his MCP server. His tool sometimes needs more input mid-call, and he is unsure whether asking for it forces him to keep an event stream open.

Under Model Context Protocol proposal SEP-2322 (Multi Round-Trip Requests, created 2026-02-03), it doesn't. The message that says more input is needed is the `InputRequiredResult`, also called the incomplete response. A server MAY send it in either of two ways: as a standalone response, or as the final message on an SSE stream. Implementations are encouraged to prefer the standalone response, which suits Kofi's setup.

If he does use an SSE stream for some calls, one hard rule applies: the server MUST NOT send any message on that stream after the incomplete response message. Further work on the call happens when the client retries the original request.